Ravi built a bridge that lets his team's chat app send messages into Claude Code, and he packaged it as a plugin. His README has a long setup section explaining where each person should paste their settings, and newcomers regularly get it wrong.

The `channels` key in the plugin manifest, `.claude-plugin/plugin.json`, fits this case. It declares the message channels a plugin provides, such as a bridge to a chat app. Once a channel is declared, Claude Code can prompt for its configuration when someone enables the plugin.

Each entry points at one of the plugin's MCP servers by its key in `mcpServers`:

```json
{
  "channels": [
    { "server": "team-chat", "displayName": "Team Chat" }
  ]
}
```

Ravi adds a `userConfig` object to that entry listing the values to ask for, so the prompts replace his manual instructions.